**Troubleshooting: odd numbers from the Claude Code Usage Report**

These entries concern the Claude API's beta endpoint `GET /v1/organizations/usage_report/claude_code`, which reports an organization's daily Claude Code usage.

**Only 20 records arrive, although far more people use Claude Code.**
Twenty is the default page size. The optional `limit` query parameter changes it, with 1 as the smallest value and 1000 as the largest. A larger page does not remove the need to check `has_more`, which is true whenever records remain beyond the current page.

**The script keeps receiving the first page.**
Paging is done with a cursor and not with page numbers. The response carries an opaque token in `next_page`, and that token has to be sent as the `page` query parameter of the following request. Values such as `page=2` are not cursors. A null `next_page` signals the end, and the records of each page are found in the `data` array.

**One developer shows up in two rows for the same day.**
Compare the `is_remote` values. This boolean tells whether the usage came from remote Claude Code sessions, such as Claude Code on the web. Remote and local usage are reported as separate rows, so a developer who used both kinds of session is split between them. A per-person total adds the rows together and does not discard one as a duplicate.

**Costs look a hundred times too high.**
Inside `model_breakdown`, the per-model list of tokens and cost, `estimated_cost.amount` is given in minor currency units. With `currency` set to `USD`, an `amount` of 186 means 186 cents, which is $1.86. The figure is an estimated cost and should be labeled that way.